**`ANTHROPIC_API_KEY` and `--api-key-stdin` in `ant` 2.0.0**

`ANTHROPIC_API_KEY` and `--api-key-stdin` are two ways to hand an API key to the `ant` CLI: one is an environment variable, the other reads a piped key. In version 2.0.0, which uses Claude API version `2026-10-21`, a key from either one travels in the `Authorization` header. With `--debug`, the request log prints it as `Authorization: Bearer <REDACTED>`. A proxy or gateway that `ant` reaches through `--base-url` or `ANTHROPIC_BASE_URL`, and that expects `X-Api-Key`, should be changed to read the key from `Authorization`.